Pricing data and material data from Xactware stand behind the estimating work that Claude does for restoration and remodeling professionals in Verisk's XactRestore. A contractor describes the job, and Claude builds or refines the estimate with that Xactware data powering the process. The Claude marketplace plugin that works this way is called Verisk XactRestore.